The developer of a moving company's estimate assistant on `claude-haiku-5-5` suspects that long chats lose their reasoning, but has no error to go on. Requests reach the Claude API through a third-party library.

With preserved thinking, a thinking block is invalid once the content before it (its prefix) changes, and comparing request bodies reveals such changes. Two comparisons apply.

Where a proxy or library that isn't yours sits in between, compare what it sends with what your code sent it. A difference there belongs with its maintainer, who can be pointed to Anthropic's "Libraries, proxies, and gateways" guidance.

Where there is only a suspicion and Claude Code isn't involved, capture the request bodies of one conversation that includes a compaction or a tool change, since plain turns don't reach that code. Compare each body with the previous one, leaving out its new turns. Whatever still differs is the change to investigate.